`inject`, a method of `W3CTraceContextPropagator`, writes the active span's trace context into a set of request headers. It is the way to connect Claude API spans to your OpenTelemetry traces when TypeScript code uses raw HTTP or some client other than the Anthropic SDK. Its three arguments are `context.active()`, the `headers` of the outgoing request and `defaultTextMapSetter`. The packages involved are `@opentelemetry/core` and `@opentelemetry/api`.

```typescript
new W3CTraceContextPropagator().inject(context.active(), headers, defaultTextMapSetter);
```